# Decision guide: archive or delete a beta resource in the Anthropic TypeScript SDK

Agents, environments and sessions are beta resources in the Anthropic TypeScript SDK, reached through `client.beta` on the SDK client. Which cleanup calls exist depends on the resource.

**Retiring an agent?** Use `client.beta.agents.archive(agentID, { ...params })`. It sends POST /v1/agents/{agent_id}/archive and returns the `BetaManagedAgentsAgent`. No `delete` method is listed for `client.beta.agents`, so there is no choice to make between the two.

**Retiring an environment?** Both options are available. `client.beta.environments.delete(environmentID, { ...params })` sends DELETE /v1/environments/{environment_id} and returns `BetaEnvironmentDeleteResponse`. `client.beta.environments.archive(environmentID, { ...params })` sends POST /v1/environments/{environment_id}/archive and returns a `BetaEnvironment`.

**Retiring a session?** Sessions also offer both. `client.beta.sessions.delete(sessionID, { ...params })` sends DELETE /v1/sessions/{session_id} and returns `BetaManagedAgentsDeletedSession`. `client.beta.sessions.archive(sessionID, { ...params })` sends POST /v1/sessions/{session_id}/archive and returns a `BetaManagedAgentsSession`.

| Resource | `archive` returns | `delete` returns |
|---|---|---|
| Agent | `BetaManagedAgentsAgent` | no method listed |
| Environment | `BetaEnvironment` | `BetaEnvironmentDeleteResponse` |
| Session | `BetaManagedAgentsSession` | `BetaManagedAgentsDeletedSession` |

Two patterns help when writing shared cleanup code. Every `archive` is a POST to a path ending in `/archive`, and it returns the resource's ordinary type, the same one `retrieve` returns. Every `delete` uses the HTTP DELETE verb on the resource's own path and returns a separate deletion type. A helper that must handle all three resources uniformly can rely on `archive`, since it is the only one of the two that agents, environments and sessions share.